# FAQ: Judging the Outcome of `/claude-api hillclimb`

The `/claude-api hillclimb` workflow improves a Claude-powered app against a fixed eval in rounds. Cases are divided into a train split, whose transcripts are read while iterating, and a held-out test split.

**Train scores rose a lot. Is that the result?**
No. Train improvement is supporting detail. The claim is the test score at baseline against the test score at the winning round, each given with a confidence interval, followed by the delta between them.

**The test score went up slightly. Is that enough to merge?**
Only if the gain clears noise. When the two confidence intervals overlap, or a paired test over the cases is not significant, the delta cannot be told apart from zero. The report says so plainly and recommends against merging. "This didn't move the needle, here's what I'd try with more budget" serves the app's owner better than a marginal gain presented as a win.

**How can someone check the improvement without trusting the score?**
The report carries two or three before/after transcript pairs. Each pair shows one prompt answered under the baseline and under the winning version, next to each other. The cases are picked because they display the behavior the changes were aimed at.

**Quality improved, but the app is still slow or expensive. What comes next?**
If the run's goal was neither cost nor latency and one of them still matters, a separate workflow takes over: `/claude-api cost-optimize` for spend, `/claude-api latency-optimize` for speed. Neither begins from the eval's failures. Each begins from where the money or the time goes and uses the same eval to confirm that quality holds.